**Briefing: Predictions and Data in Crunchbase MCP**

**Subject.** Crunchbase publishes Crunchbase MCP in the Claude marketplace at claude.com/marketplace/plugins/crunchbase-mcp. It delivers private market data and predictive signals to AI tools and agents, so that users can research organizations, compare their performance and spot emerging trends using company data, market signals and forward-looking predictions.

**What it forecasts.** Predictions address a company's likely next move. Crunchbase gives six examples: funding, acquisition, IPO, growth, shutdown and headcount cuts. An estimated current valuation is available alongside these forecasts.

**How certainty is expressed.** Each prediction has a confidence tier attached, Crunchbase says. The company's stated reason is that tiers let a user sort an entire market by likelihood instead of going through profiles one at a time.

**Figures reported by Crunchbase**

| Figure | What it counts |
|---|---|
| 15M+ | Predictions, refreshed weekly |
| 80M | Users whose aggregated activity feeds the dataset |
| 1,000+ | Public sources |
| 600k+ | Data team members, VC partners and subject-matter experts |

The last three rows describe the dataset behind Crunchbase MCP. Crunchbase calls it the only dataset that brings those three inputs together, and that statement is the company's own claim.

**Tools.** Most of the tools in Crunchbase MCP fall into two families whose names start with `cb_expert` and `cb_list`. Six tools sit outside those families: `cb_search_query`, `cb_entity_get`, `cb_entity_autocomplete`, `cb_reference`, `cb_knowledge_center` and `cb_metering_get_state`.